Reading the base URL from the Anthropic backend gives an unchanged value after you upgrade the Claude Java SDK for API version `2026-10-21`, but the method you call is different. On `AnthropicBackend`, the accessor to use is `baseUrl()`. The earlier accessor, `getBaseUrl()`, is gone in that release, and `baseUrl()` returns what it used to return.

```java
// backend is an AnthropicBackend
backend.baseUrl();
```